**An ended batch is not always a fully answered batch**

The Claude Message Batches API processes a set of Messages API requests asynchronously and records an outcome for each one separately. Most batches complete within 1 hour and none runs longer than 24 hours. The outcomes can be read for 29 days after the batch's creation.

In the Java SDK the outcomes arrive as a stream. Calling `client.messages().batches().resultsStreaming(batch.id())` yields a `StreamResponse<MessageBatchIndividualResponse>`, where `StreamResponse` lives in `com.anthropic.core.http`. The stream is declared in a try-with-resources statement, and `results.stream().forEach(...)` visits each response in turn.

A `MessageBatchIndividualResponse` carries the caller's identifier in `customId()` and the outcome in `result()`. Four accessors on the result correspond to the four possible outcomes: `succeeded()`, `errored()`, `canceled()` and `expired()`. Each is handled with `ifPresent`. The listing below audits a batch and builds a queue of work to send again.

```java
List<String> resubmit = new ArrayList<>();

try (StreamResponse<MessageBatchIndividualResponse> results =
        client.messages().batches().resultsStreaming(batch.id())) {
    results.stream().forEach(response -> {
        String id = response.customId();
        response.result().succeeded().ifPresent(ok -> System.out.println(id + ": ok"));
        response.result().errored().ifPresent(failed ->
            System.out.println(id + ": " + failed.error().error()));
        response.result().canceled().ifPresent(canceled -> System.out.println(id + ": canceled"));
        response.result().expired().ifPresent(expired -> resubmit.add(id));
    });
}
```

Two of these branches deserve attention. For an errored request the error sits two levels down, so the doubled call `failed.error().error()` is intentional. An expired request must be resubmitted, which is why the listing saves its custom ID. A handler that looked only at `succeeded()` would skip the errored, canceled and expired entries without reporting them.